**One child org lacks project tags. How do I report on the rest? (Go SDK)**

*Parent key, filter by project, `400`. I know that one of our organizations has no access to project tags.*

That organization is the cause. In the Usage and Cost Analytics API (reports by project are in beta, header `analytics-usage-cost-2026-08-24`), a request that groups or filters by project with a parent organization's key returns `400` if any organization it reads doesn't have access to project tags.

List the other organizations in `organization_ids`, which is `OrganizationIDs` in Go. The spelling differs elsewhere:

- curl: `organization_ids[]`
- Java: `organizationIds`
- PHP: `organizationIDs`
- C#: `OrganizationIds`

Naming the organizations this way doesn't lift anything else; the remaining rules for parent organizations continue to apply to the request.